Late in a deal, an M&A attorney named Kwame sees that the diligence notes for one supplier agreement give no expiration date. Similar agreements with that supplier run for three years, and he wonders whether the draft contract list will simply assume the same term.

The material-contract-schedule skill, part of the corporate-legal plugin in Anthropic's claude-for-legal repository, tells Claude not to. Its instruction is to pull schedule data from existing diligence extractions, and it is explicit about gaps: "If a field is missing, flag it — don't guess." The rule covers the fields the schedule typically needs, such as counterparty name, date, term or expiration, and annual or total value. The schedule backs a representation in the purchase agreement that it lists all Material Contracts. The missing expiration date is therefore meant to reach Kwame as a flagged gap.